A backend developer at a language-learning startup has a puzzling bug. The first batch of his Amazon Bedrock listing shows only his own items, as intended, but the second batch no longer respects that restriction. His loop sends the filter once and afterwards sends only the continuation token.

The cause lies in how List Memory Stores (Amazon Bedrock), a beta Claude API endpoint, paginates. It lists memory stores (Managed Agents resources that attach to sessions) using an opaque cursor: the `next_page` value of one response goes into the `page` query parameter of the next request. That cursor doesn't carry filters, so they must be resent with every request.

```http
GET /anthropic/v1/memory_stores?created_by_me=true
GET /anthropic/v1/memory_stores?created_by_me=true&page=page_N
```

Here `page_N` stands for the `next_page` value that the first call returned. The same goes for `include_archived`, `created_at[gte]` and `created_at[lte]` whenever he uses them.